Ingrid is preparing a new laptop and writing her configuration files before she launches any tools. She wants Claude Code to have a stronger reviewing model ready by default, without starting a session just to choose one.

The `advisorModel` setting does this. It configures a persistent default for the Claude Code advisor, the second model that Claude consults at key moments in a task. Ingrid puts this in her settings file:

```json
{
  "advisorModel": "opus"
}
```

The advisor requires a main model that supports it, and Claude Code doesn't invoke a saved advisor that an `availableModels` allowlist in the settings excludes. The advisor is deprecated and turns off in January 2027. Using it later requires `CLAUDE_CODE_ENABLE_DEPRECATED_ADVISOR` set to `1` on Claude Code v2.1.353 or later.